An ML engineer wants to point τ²-bench, Sierra's benchmark for agentic tool use, at a Claude model and is unsure what string to type for the model name.

The τ-bench setup guide of Anthropic's "Picking the Right Model" workshop gives the rule and the reason: τ²-bench routes its model calls through LiteLLM, so Claude models are addressed as `anthropic/claude-<id>`. Claude Haiku 4.5, for instance, is written `anthropic/claude-haiku-4-5`.

The same form goes to both model flags of `tau2 run`: `--agent-llm`, for the agent that calls the domain tools, and `--user-llm`, for the simulated user it talks to. The workshop's smoke test shows it in place:

```bash
tau2 run \
  --domain airline \
  --agent-llm anthropic/claude-haiku-4-5 \
  --user-llm anthropic/claude-haiku-4-5 \
  --num-tasks 1 \
  --num-trials 1
```